Gathering data, examining files and building components according to user needs are tasks that Claude carries out autonomously on one platform for creating business applications from natural language prompts. Anthropic's customer story describes this autonomous operation as lasting throughout the application-building process at Spring.new, which runs Claude on Google Cloud's Vertex AI.